**Finding a customer's detail on a Claude API user profile**

The platform's own reference for an end customer is returned as `reference_id`, and the time the customer opened an account with the platform as `onboarded_at` (RFC 3339, UTC). Whether that account is `active`, `suspended` or `blocked` appears in `account_status`. The kind of entity (`individual`, `business`, `non_profit` or `government`) is `entity_type`, the ISO 3166-1 alpha-2 code is `country`, and the platform-computed hashes of email address and name are `email_hash` and `name_hash`. Each stays `null` until supplied. All belong to `external_user_details` on the beta `BetaUserProfile`, an object missing under the `user-profiles-2026-03-24` and `user-profiles-2026-08-18` beta headers.